**Q: Who is responsible for image size in Claude computer use, and what grid do the click positions refer to?**

Your application is responsible for size. Screenshots that you return to the computer toolset (`computer_toolset_20260801`) must already fit the model's image limits when you send them.

Click positions are given in the pixel space of the full screenshots you return. The toolset entry declares no display dimensions, and those full screenshots are the reference. If you shrink a capture to fit the limits, Claude's coordinates describe the shrunken image that you sent.

A `zoom` call doesn't change this. After Claude zooms, its next `left_click` is still expressed in full-screenshot pixels, not in the pixels of the zoomed image.